`@anthropic-ai/google-cloud-sdk` is the npm package for Claude Models on Google Cloud (Anthropic managed) in the Anthropic TypeScript SDK.

```bash
npm install @anthropic-ai/google-cloud-sdk
```

It provides `AnthropicGoogleCloud`, a client that is in beta. The workspace ID reaches the client either as `workspaceId` in the constructor or through the `ANTHROPIC_GOOGLE_CLOUD_WORKSPACE_ID` environment variable. `AnthropicVertex` is a different client, made for the Google managed offering.